**Inline rubric or uploaded rubric for a Claude Managed Agents outcome: how do I pick?**

Decide by whether you want to reuse it. A rubric is the markdown list of criteria that the grader applies to the agent's artifact, and the `user.define_outcome` event in Claude Managed Agents (beta) accepts it either way. For one rubric shared across sessions, upload the markdown through the Files API and reference its ID. Otherwise, pass the markdown directly on the event as text. In Python:

```python
RUBRIC = "- Projects revenue for at least 5 years forward"
Path("/tmp/rubric.md").write_text(RUBRIC)
rubric = client.files.upload(file=Path("/tmp/rubric.md"))

from_file = {"type": "file", "file_id": rubric.id}
inline = {"type": "text", "content": RUBRIC}
```

Either dictionary goes in the event's `rubric` field.